A property management company is chasing a contractor over faulty roofing. Its accounts clerk has just received a check from the contractor for part of a disputed amount, with a note written on it. Meanwhile the lawyer's notes for the letter concede that site access was sometimes delayed.

Both points fall under question 14 of the `/demand-intake` skill in Anthropic's claude-for-legal litigation-legal plugin, asked for material demands or with `--full`. The first check is whether anything in the letter could later be characterized by the counterparty as an admission of fact or liability. The second is whether the demand risks inadvertently satisfying, or purporting to accept, a separate claim.

The skill illustrates accord and satisfaction with one example: cashing a check marked "payment in full" can end a disputed debt. Specific risks are flagged in the intake file under Admission / accord-and-satisfaction risk, ahead of drafting.